A site reliability engineer browsing Anthropic's oncall-kit repository on GitHub wanted to see sample data where an alert does not fit any problem the team already recognizes. She found it in `test-fixtures/corpus/threads/INC-2045.md`, a made-up incident thread dated 2026-06-03 and labeled "FICTIONAL — test fixture". An alerts bot reports `cert-expiry` firing at 08:31. The fictional responder, Dan Kovac, first asks whether it is "one of our usual four", decides that none match, and writes that he is "going first-principles". He traces the alert to a certificate expiry warning on an internal CI dashboard, rotates the cert, and resolves the thread 18 minutes later with metrics back to baseline. The thread is test data, so its people and events are invented and describe no real outage.